An agronomist analyses crop yields over several requests to the Claude Messages API, using the code execution tool. She wants Python variables defined in one request to still exist in the next, and she asks which version of the tool offers that.

Version `code_execution_20260120`, declared with the `CodeExecutionTool20260120` entry in `tools`, adds REPL state persistence to version `code_execution_20250825`. With REPL state persistence, the Python interpreter state, such as variable bindings, persists across requests. Two conditions come with it. The persistence applies with programmatic tool calling, and it holds across requests that reuse the container. Her follow-up requests therefore need to reuse the container for the yield variables to carry over. `CodeExecutionTool20260521` is also described as a code execution tool with REPL state persistence, and Anthropic's code execution tool guide covers what each version adds.